A marine biologist asked an AI to turn her field counts into a summary figure, and the figure was wrong. She rephrased the whole request three times without learning whether the trouble lay in the data, the statistics or the plot.

AI Fluency for Scientists (beta), a course on Claude Academy, recommends a different response when you ask AI for help with something and it fails: break the job down into steps to troubleshoot where something went wrong. For each step, name four things:

- its inputs
- its process
- its outputs
- how you would check it

Then work on one step at a time. She might begin with cleaning the counts, check the clean table, and move to the statistics only afterward, so the failing step can be found.